The 8D is a report made of eight disciplines, as laid out in the root-cause-capa skill of Anthropic's Claude for Manufacturing plugin. They are D1 Team, D2 Problem description, D3 Interim containment, D4 Root cause, D5 Chosen corrective actions, D6 Implement and verify, D7 Prevent recurrence, and D8 Close and recognize. The skill drafts a manufacturing problem's report in this fixed shape.